The accessibility rules of the `k12-lesson-plan-creation` skill in anthropics/k12-teacher-skills start from the fact that lesson pages get photocopied. Meaning lives in the words, never in color, position or decoration alone, so students are pointed to "the Evidence column," never "the box on the right". Color is welcome, but never as the only carrier of meaning. Every write-in space is labeled with what goes in it, and anything drawn rather than written, like a number line, states its task in words.